In Ruby, a String and a Symbol with the same letters are not equal, and that difference matters when waiting on a Claude API Message Batch. The Claude Ruby SDK reports both batch statuses and result types in Symbol form. Code that polls for completion must therefore compare `processing_status` with `:ended`, not with `"ended"`.

```ruby
status = client.messages.batches.retrieve(batch.id).processing_status
status == "ended" # never matches
status == :ended  # matches once the batch has ended
```

As a loop that waits a minute between checks, this becomes `sleep 60 until client.messages.batches.retrieve(batch.id).processing_status == :ended`.